Dan, a site reliability engineer, is going through a list of commands that Claude Code was stopped from running. One row is described as tidying up old build files, which sounds harmless, and he is about to approve it on that summary alone.

The list is the **Recently blocked** tab of `/permissions` in the terminal, which shows actions stopped by auto mode, the mode in which a classifier reviews tool calls in place of routine permission prompts. The row's description was written by Claude or by the tool, so Dan shouldn't base his decision on it. He highlights the row, reads the actual command or input shown below the list, and presses `r` to approve only if that is what he intended.

For a colleague who works in screen reader mode, the layout differs: every command and input appears before the list.